**What restocking, repricing and pausing mean for tickets in ACME Tickets**

A restock in the entertainment demo of anthropics/commerce-agents means releasing held seats by way of `add_capacity`, and stock means the count of open seats. When a price moves, the fee lines stay as they were. An attempt to pause a tier ends in the error `ChangeNotApplicable`. The class that maps merchant operations onto the shared ticketing engine this way is the demo's `MerchantBackend`, `MockTicketingMerchant` in `api/mock_merchant.py`.